"Old issues delete themselves" is how a crossword magazine's developer sums up his design. His Java service uploads each week's answer sheet for Claude with a seven-day lifetime, and he treats that as the whole clean-up story.

The summary claims more than the Claude Files API promises. In the Claude Java SDK, `expiresInSeconds` sets when a file expires:

```java
FileMetadata answers = client.files().upload(
    FileUploadParams.builder()
        .file(Paths.get("/path/to/doc.pdf"))
        .expiresInSeconds(604800L)  // 7 days
        .build());
```

After that point, a message that references the expired file fails. Expiry isn't a guaranteed-deletion control, though. Before relying on it for data handling, he should read File expiration at `https://platform.claude.com/docs/en/build-with-claude/files.md`. A more accurate summary says that old answer sheets stop working in messages after a week. Calling `client.files()` with no beta header, as above, needs SDK 2.56.0 or later.